**I'm new to the Compliance API. Some of our members own plugins containing their own files. Can I see when one of those archives gets downloaded?**

You can. The Claude Compliance API activity feed, at `GET /v1/compliance/activities`, includes the type `claude_plugin_archive_accessed`. It records that a version archive of a member-owned plugin, containing that member's own files, was downloaded.

Four string fields tell you what was fetched:

- `marketplace_id`: the member's personal marketplace that the plugin belongs to.
- `owner_user_id`: the member who owns the plugin.
- `plugin_id`: the plugin whose archive was downloaded.
- `plugin_version_id`: the version whose archive was downloaded.

The activity also has an `actor` field, separate from `owner_user_id`. To list only these events, pass `claude_plugin_archive_accessed` in the `activity_types[]` query parameter.